**Decision record: adopting Resumable Messages for course generation**

*Context.* Our service asks Claude to write full course manuals. Some responses end in the middle of a sentence, and asking again produces a different manual when we wanted the remainder of the first one.

*Fit.* Resumable Messages address three cases: a turn needs more output than one request allows, a turn needs more time than one request allows, or long responses break off inside a sentence or a tool call. Our manuals match the first and the third. With the feature, one assistant turn covers several requests joined by a resumption token, and Claude continues from the point where it stopped.

*Decision.* We let the Anthropic SDK resume for us. We pass its auto-resume helper at client creation, with a limit on the resuming requests of each turn, and receive the combined output as one response.

*Consequences.*
- That single response can come from several requests, and the API bills each of them. Cost estimates must count requests, not returned responses.
- The feature is in beta wherever it is offered: the Claude API, Amazon Bedrock, Claude Platform on AWS, Claude Models on Google Cloud (Anthropic managed and Google managed) and Microsoft Foundry. It is provided under our agreement with Anthropic, such as the Commercial Terms of Service, and the Beta Services section of the Service Specific Terms.
- A later move to Amazon Bedrock has two limits. The feature is not available in AWS GovCloud, and on bedrock-runtime it works through InvokeModel only, not through Converse.